**Which key should hold Claude Code settings in a new gateway deployment**

For a new Claude apps gateway deployment, put each managed policy's Claude Code settings under `code`, with Claude Code v2.1.296 or later on the gateway server:

```yaml
managed:
  policies:
    - match: {}
      code:
        permissions: { deny: ["Read(./.env)"] }
      desktop: {}
```

Older files may spell the block `cli`, the legacy key, or use its earlier name. That earlier name is `settings`, which the gateway continues to treat as an alias. Don't mix either older spelling with `code` in one file, because the gateway then refuses to start.